# Worked example: `/security-review` in a repository with no remote

Priya has a local Git repository with commits on `main` and no remote. She runs `/security-review` in Claude Code and sees this:

```text
Error: Shell command failed for pattern "!`git diff --name-only origin/HEAD...`": [stderr]
fatal: ambiguous argument 'origin/HEAD...': unknown revision or path not in the working tree.
```

The command compares her branch with `origin/HEAD`, the local ref that records the default branch of the `origin` remote. Her repository lacks the ref, so the review never begins. The message could equally have quoted `git log` or a different `git diff`.

She adds a remote and fetches, which must happen before the ref is created, then asks the remote for its default branch:

```bash
git remote add origin <url>
git fetch origin
git remote set-head origin --auto
```

Git answers `error: Cannot determine remote HEAD`. Her remote is empty, so it advertises no default branch, and she has to name one explicitly. The other failure of `--auto`, `error: Not a valid ref`, would have meant that her clone doesn't fetch the default branch and that the refspec needs widening first.

Because the remote is empty, she pushes before naming the branch:

```bash
git push -u origin HEAD
git remote set-head origin main
```

The ref now exists, but `/security-review` sees an empty diff. `origin/HEAD` points at the branch she just pushed, so there is nothing to compare until her branch diverges from it.